**The draft 2020-12 meta-schema check and `$schema`**

The JSON Schema draft 2020-12 meta-schema check is one of two tests Claude Code runs on the input schema of a Model Context Protocol (MCP) tool. It covers schemas that have no `$schema` declaration and schemas that declare draft 2020-12. A schema that declares any other dialect skips it. The other test still applies to that schema: top-level property names must be 1 to 64 characters and use only ASCII letters, digits, `_`, `.`, and `-`.